A language-tutoring company gives each product team its own workspace. Its provisioning script sends the same three caps for every group it finds, and some calls are rejected. The script assumes all groups are alike, but in the Rate Limits API on Claude Platform, the limiter types (the kinds of cap) that a workspace can set depend on the entry's `group.type`:

* `model_group`: `requests_per_minute`, `input_tokens_per_minute`, `output_tokens_per_minute`, `input_tokens_per_minute_cache_aware`, `tokens_per_minute`, and `tokens_per_day`
* `web_search`: only `tool_uses_per_second`
* `batch`: only `requests_per_minute`

The script should branch on `group.type` before calling the Set Workspace Rate Limits endpoint. A daily token cap belongs on a model group, a search cap is expressed in tool uses per second, and a batch cap in requests per minute. These calls need Admin API credentials, and setting workspace limits isn't available on Claude Platform on AWS.